**Auto mode safety check (Claude Desktop on 3P)**

The safety check in Auto mode reviews the actions Claude takes in a Claude Desktop on 3P session and blocks any that it judges risky. Sessions request this review from the model provider, which is Anthropic's Claude API when `inferenceProvider` is `anthropic`. A request that asks for the review also carries a description of the session to the provider, including details such as folder paths and a user name.